Hana studies zebrafish development. When she asks Claude for experiment ideas, the suggestions could have been written for any lab, so she spends the start of each conversation describing her project again.

AIs such as Claude tend to give generic answers unless they have context about the user's work. The remedy is to build a system in which the AI can access the information it needs, so that conversations don't begin from scratch. Standing instructions are one way to do this: Hana adds an instruction in Claude's Settings, and new chats should follow it. For a fuller setup, the Claude Academy course "AI Fluency for Scientists (beta)" has a section titled "Give AI the context and goals it needs", which ends with an AI that already knows her research, methods and goals.